**Q: In code review I flagged `() => bundle` as pointless. Passing `bundle` straight to `.replace` does the same thing, doesn't it?**

It doesn't, and the `build-mcp-app` skill in Anthropic's `mcp-server-dev` plugin calls the function form important. The line in question inserts the minified `@modelcontextprotocol/ext-apps` bundle into an MCP-app widget's HTML at a placeholder comment:

```ts
const widgetHtml = readFileSync("./widgets/widget.html", "utf8")
  .replace("/*__EXT_APPS_BUNDLE__*/", () => bundle);
```

When the replacement argument is a plain string, `String.replace` interprets `$…` sequences inside it, and the minified bundle is full of such sequences. A replacer function avoids that interpretation, so keep `() => bundle` rather than the bare string.